Why would a change that broke one app not earn a new first number? A developer of a subtitle-polishing tool asks this after a minor update to the `Anthropic` NuGet package tripped a rare code path in her app, while colleagues with ordinary Claude API calls noticed nothing.

The Anthropic C# SDK weighs expected real-world impact when it numbers a release. It generally follows SemVer, where incompatible changes bring a major version, but a backward-incompatible change that isn't expected to impact the vast majority of users in practice may be released as a minor version. An app with unusual usage can fall in the small affected group. (A second exception covers internals that are technically public but not intended or documented for external use.) Her practical step is a test for the rare path, run on each minor update.